Testing a new alert rule against stored October events, a developer at a ski resort sees it fire on an entry that reads "accepted_risk to accepted_risk." The rule is meant to catch only real edits to a security control's attestation on Claude's Security posture page.

The entry is valid. In the Activity Feed of Claude's Compliance API, `action` `changed` on an `org_security_control_attestation_updated` activity means the attestation was saved again with another value, and `renewed` means the same value. On or before October 23, 2026 (UTC), however, `changed` can also record a same-value save. Such an activity has a `created_at` on or before that day and a `status` equal to `previous_status`.

Comparing the two fields keeps those saves out of the alert, as this Python check does:

```python
real_edit = (
    activity.get("action") == "changed"
    and activity.get("status") != activity.get("previous_status")
)
```